**Q: I've got one novel and a long list of questions about it for Claude Opus 5.6. What's a tidy Python way to batch these with the novel cached?**

Use the Message Batches API with a list comprehension over `enumerate(questions)`. The novel goes in a system prompt marked for prompt caching:

```python
import anthropic
from anthropic.types.message_create_params import MessageCreateParamsNonStreaming
from anthropic.types.messages.batch_create_params import Request

client = anthropic.Anthropic()

shared_system = [
    {"type": "text", "text": "You are a literary analyst."},
    {"type": "text", "text": large_document_text, "cache_control": {"type": "ephemeral"}}
]

message_batch = client.messages.batches.create(
    requests=[
        Request(
            custom_id=f"analysis-{i}",
            params=MessageCreateParamsNonStreaming(
                model="claude-opus-5-6",
                max_tokens=16000,
                system=shared_system,
                messages=[{"role": "user", "content": question}]
            )
        )
        for i, question in enumerate(questions)
    ]
)
```

Every request receives an identical `shared_system`, and the user message is the only prompt content that changes. The index `i` labels the requests `analysis-0`, `analysis-1` and so on.